Customers of a patent-summary service get a credit whenever Claude declines to summarize a filing. The product manager wants to know what those declined calls cost the company, and proposes one flat rule for all of them.

No single rule fits on the Claude API. A declined call is a classifier refusal, marked by `stop_reason` equal to `refusal`, and its billing depends on timing and category. When the refusal comes partway through the response, it is billed. When it comes before any output, it is billed for certain categories, which Anthropic's pricing page for refusals and fallback lists.

The service can record what it needs for each refused call:

```python
if response.stop_reason == "refusal":
    details = response.stop_details
    category = details.category if details else None
    print(category, response.usage.output_tokens)
```

This Python SDK code allows for a missing category, because `category` can be `null`.